**Pricing a question-and-answer session over a packet capture**

Analysts in a network forensics app ask many questions about the same 200,000-token traffic summary, and the developer's estimate counts every question at full input price. His verified company runs the app on Claude Mythos 5.

Prompt caching gives repeated content its own rates: a charge to write it to the cache and a lower one to read it back. Claude Mythos 5 prices, per million tokens (MTok), work out as follows:

| Item | Rate | For 200,000 tokens |
| :-- | :-- | :-- |
| Input | $10 | $2.00 |
| 5-minute cache write | $12.50 | $2.50 |
| 1-hour cache write | $20 | $4.00 |
| Cache read | $1 | $0.20 |

Answers are billed as output at $50 / MTok. The $1 read price is specific to this model, since cache read rates differ across Claude models.